**Q: We blocked user marketplaces and now Anthropic's official marketplace has vanished too! Were everyone's plugins deleted?**

Nothing was deleted. In Claude Desktop on third-party (3P), `userPluginMarketplacesEnabled` set to `false` hides every marketplace that your organization didn't provision, and the app neither installs nor loads plugins from them. That includes marketplaces registered from a terminal, and Anthropic's official marketplace is among those hidden. If users need the official one, provision it yourself.

Plugins that were already installed from hidden marketplaces stay on the device and load again when you lift the setting. Plugins in the organization plugins directory and plugins that users uploaded aren't affected by this key.